**Our logs show `temporarily_unavailable` on some fallback credit retries and `not_enabled` on others. Should both be resent?**

Resend only the first. These are `reason` values in `usage.fallback_credit`, the outcome object of the Claude API's fallback credit beta, which covers retries of refused requests on another model.

`temporarily_unavailable` means the token couldn't be checked, so send the same request again within the 5 minutes. `not_enabled` and `reprice_unavailable` mean the request was served with no credit. There is nothing to change for those two, and they appear in either redemption mode, `strict` or `best_effort`.

You may also see `expired`, which means the 5 minutes have passed or a single-use token can't be used. Redeeming that token isn't possible.